**Q: Does the drug database in Amass only contain approved medicines? That's what I figured.**

It doesn't. DrugCore, the drug dataset in the Amass Connector, holds 22K+ harmonized drugs and molecules according to the connector's Claude marketplace listing, and 5,200+ of those are approved. Approved drugs are therefore a subset of the total. The listing says DrugCore comes with modality, mechanism of action, targets and development stage. It also includes synonyms, structures and ChEMBL relationships. DrugCore is one of six datasets, called Cores, that Amass cross-links in the connector, and Claude reaches it through `search_amass_drugcore_records` and `get_amass_drugcore_record`.